**Adding an extra input to Claude's shell calls is not possible**

A developer might wish that Claude's shell command requests carried one more input field, and look for a place to declare it. No such place exists in the Claude API. The shape of those inputs is built into Claude's model and cannot be changed, which is also why the developer supplies no `input_schema` at all. The term for this property is schema-less, and it describes the bash tool, `bash_20250124`.